**`max_fenced_chars` in commerce-agents**

`max_fenced_chars` is the size cap on a fenced result in Anthropic's commerce-agents repository, and it defaults to 12,000 characters. Product details return every variant of a family (a product with options) inside one such result. Each variant's compact row runs 70 to 120 characters, so a family holds up to about sixty variants. Exceeding the cap raises no error; the result is simply cut short. For that reason `docs/backends.md` tells implementers to check their largest family against the cap.